**Why a plugin's own connector may not connect**

A Claude for Government user can install a plugin in Claude Desktop that declares its own connectors and still find that they don't connect. The declaration alone does not settle the outcome, because administrator settings determine whether such connectors are able to connect. Connectors that the administrators themselves supply are listed in a specific place, which the user reaches through **Plugins > Connectors**.